# Annotated instructions for an agent that uses async tools

The lines below come from a system prompt for a Claude Managed Agents session with async tools (beta, header `managed-agents-2026-04-01`). In such a session the agent starts scripts, and scripts do their work through tool calls. The note after each line gives the platform rule behind it.

> Call your tools only from inside a script.

A tool call that the agent makes outside a script doesn't run and produces no event, and the agent receives an error. A call from the agent or a script to a tool that the session lacks, such as a removed one, ends the same way. Calls to a tool of an MCP server that the API couldn't use also fail, though these can have events. Scripts have no route to files, the network or credentials except calls.

> Start every `bash` command with its own `cd` and variables.

```bash
cd /workspace/site && NODE_ENV=test npm test
```

In a cloud environment, one shell serves every script of the thread. A directory change or exported variable may survive into the next call, including another script's call, or vanish because the shell restarted.

> Give each script its own output file.

Two calls can run at once even when they edit the same files. Overlap is never guaranteed, so instructions shouldn't depend on it either. In a self-hosted sandbox, several `bash` calls can be open together, and the worker picks the shell for each.

> Stop anything that you start in the background, and check that it's alive before using it.

In a cloud environment, a background process can survive its call's timeout or an interrupt, and it doesn't keep the thread `running`. A few minutes without calls to the sandbox can stop it, open script or not.